**`web_fetch.url_sources`**

`url_sources` is an optional attribute of the `web_fetch` entry under `tools.agent_toolset_20260401.configs` in `anthropic_beta_agent`, the Managed Agents agent resource of the Anthropic Terraform provider. It sets which sources contribute URLs that the web_fetch tool may fetch. Its optional nested attributes are `client_tool_results`, `server_tool_results` and `user_input`. Omitting `url_sources`, as the configuration below does, allows every source.

```terraform
tools = [{
  agent_toolset_20260401 = {
    configs = [
      { web_fetch = { enabled = true } }
    ]
  }
}]
```